Tuning the menus of his indie puzzle game takes Dmitri dozens of small changes an hour. He reads through all of them at the end anyway, so being asked by Claude Code before each file change only slows the loop.

The permission mode for him is Accept edits. Permission modes in Claude Code set what Claude runs without asking, and Accept edits lets three kinds of action through: reads, file edits, and common file system bash commands. It is meant for iterating on code that the user reviews after the fact, which is how Dmitri already works. He presses shift-tab to cycle through manual, accept edits, plan and auto, stops when the status bar at the bottom shows accept edits, and does his review once Claude has made its changes.